**What would I actually use Etherscan in Claude for, day to day?**

The connector's listing in the Claude marketplace suggests five uses. You can investigate wallets and transactions, inspect and audit contracts, trace token flows, monitor gas, and get onchain questions answered in plain language. The listing presents all of this as working across every major EVM network from one connector, so you would not switch tools when moving from, say, Ethereum to Polygon. In practice that could mean asking Claude where tokens from an address went or what gas prices are right now, with the Etherscan connector supplying read-only public blockchain data.